**Q: I found SEP-2133 on MCP extensions and it's marked Final. Can I implement straight from it and assume it matches the protocol today?**

No. SEP-2133, titled "Extensions", is a Standards Track proposal for the Model Context Protocol (MCP), written by Peter Alexander, created on 2025-01-21 and submitted as PR #2133. It did reach Final status, and it is now preserved as a historical record of the design as it was accepted. Changes made to the protocol after finalization do not appear in it. For authoritative requirements, go to the current MCP specification and its changelog. SEP-2133 is useful for understanding what was accepted, but where it and the current specification differ, the specification is the one to follow.